A chess coaching app asks Claude to analyze a hard position. The reply runs out of room while Claude is still reasoning, and the app's retry logic appends the partial reply to the history and sends it straight back. The Claude API responds with a 400 `invalid_request_error`:

```text
messages.{i}: The final block in an assistant message cannot be `thinking`.
```

The request ends on an assistant message whose last block is a thinking block, the block type for Claude's reasoning. A response that was cut off is a frequent source of this shape.

Two fixes are available. The developer can add a `user` message after the partial assistant message. Alternatively, he can delete the cut-off message and send the request again with a higher `max_tokens`, the limit that thinking and text share.